**How to Review and Turn Off Claude Desktop's Default Telemetry**

This procedure is for administrators deploying the Claude Desktop application, including Claude Desktop on third-party (3P) mode, where inference runs through a provider the organization configures.

1. **Learn what is sent out of the box.** With no changes from you, the app sends operational telemetry to Anthropic: crash reports and product analytics. Neither category includes the text of prompts or responses.

2. **Check how Anthropic treats what arrives.** Anthropic's Privacy Policy, at https://www.anthropic.com/legal/privacy, describes how Anthropic handles the data it receives.

3. **Study the data flows if you want more detail.** The Anthropic Trust Center, at https://trust.anthropic.com, hosts security architecture, threat-model, and data-flow documentation for both Claude Desktop and Claude Desktop on 3P.

4. **Identify how your deployment is managed.** Some organizations author the app's configuration in MDM or host their own bootstrap server. Others manage Claude Desktop on 3P from the Enterprise Admin Console, which Anthropic hosts and which appears as **Organization settings** on claude.ai.

5. **Disable the telemetry if you decide to.** Managed configuration can turn operational telemetry off fully. An organization run from the Enterprise Admin Console can make the same change from the console. Either route disables both crash reports and product analytics, since the telemetry can be disabled entirely.